The Anthropic Privacy Center article "How can I delete or rename a conversation?" is written for Claude's consumer products. Its scope includes plans such as Claude Free, Pro and Max, as well as Claude Code when an account from one of those plans uses it. Commercial products, for example Claude for Work and the Anthropic API, fall outside that article and are documented separately.